"Summarise tides.csv for this weekend," reads the prompt in a sailing school's planning tool. The developer attached the file with `mount_path: "/tides.csv"` and assumed the bare name would point the agent to it.

Neither the bare name nor `/tides.csv` is where the file sits. In Claude Managed Agents (beta), the agent's working directory defaults to `/workspace`, while files uploaded through the Files API and attached as session resources are placed under `/mnt/session/uploads/`. The `mount_path` value is rooted in that directory, so the tide table is at `/mnt/session/uploads/tides.csv`.

A prompt that points the agent at an uploaded file should use the full path. The corrected instruction is "Summarise /mnt/session/uploads/tides.csv for this weekend." Had the developer set no `mount_path`, the path to spell out would have been `/mnt/session/uploads/<file_id>`, with the real file ID filled in.